**Does `workspace_id` in the `anthropic` provider block choose the workspace, or only check it? I've heard both.**

Both are right, depending on the credential. Take the two-configuration setup on the Claude API, where one Terraform configuration creates a workspace and a second manages Managed Agents resources in it. Ordinarily the credential determines the workspace, and setting `workspace_id` in the second configuration's provider block works as a guard: Anthropic's Terraform provider stops if the credential acts in some other workspace. Set it there for that reason.

A personal or service account key scoped to the organization behaves differently. With such a key, `workspace_id` determines the workspace instead of the credential.